Marcus, a customer success manager, notices two kinds of stuck readers. Some land on an error-fixing page when they never finished setup. Others follow the setup guide, hit an error, and have nowhere to go.

The linking best practices in the `/kb-article` skill, from the customer-support plugin in Anthropic's knowledge-work-plugins repository, call for links in both directions between these two article types. A troubleshooting article, which diagnoses and resolves a specific problem, points to the setup steps: "For setup instructions, see [How to configure X]". A how-to article, which gives step-by-step instructions for a task, points to the fixes: "If you encounter errors, see [Troubleshooting X]".

Marcus would add the first sentence to his error page and the second to his setup guide, replacing X with the feature's name, so each reader can reach the page they need.